**Will a `description` beside `anyOf` break my schema?**

*A colleague warned that `anyOf` has to be completely alone in its object when we use Claude's structured outputs.*

The warning goes too far. Annotations such as `title` and `description` can sit in the same schema object as `anyOf`. The Claude API returns a 400 error when `anyOf` shares its object with keywords such as `type` or `properties`. This version is valid because each `type` lives inside a branch:

```json
{
  "title": "Order reference",
  "description": "Numeric ID or text code",
  "anyOf": [{ "type": "integer" }, { "type": "string" }]
}
```

Adding a `type` next to `title` would make it fail. Strict tools (`strict: true`) and JSON outputs share the rule, though some rules and limits differ on Claude 5.5 and earlier models.